**I set `installedUpdateEnforcementHours` to 24 for Claude Desktop, so I expected every laptop to restart a day after our install. Many haven't. Isn't that wall-clock time?**

It isn't. For the automatic restart that `installedUpdateEnforcementEnabled` turns on, available in third-party (3P) deployments with `disableAutoUpdates` set, the waiting hours count only while Claude Desktop is open and the computer is awake. They also start again from zero each time the app starts, so a laptop that sleeps or reopens the app often can take much longer than a calendar day.

Running work delays it too. The restart waits while Claude is working on a task. The one exception is a task on an SSH host that the app expects to pick up again afterward, which doesn't hold the restart back.